**Planning capacity when two models share a request**

Teams that budget Claude API throughput by model should expect a refused request to touch more than one budget. The model that declined has used part of its own limits, and the model that took over has used part of its own. A try that never got going because a rate limit stopped it adds one to the request count and nothing to token use. This per-attempt counting is how server-side fallback (beta, turned on through the `fallbacks` field) applies rate limits.